The manager of a wedding-venue brand asks a simple thing: what can the "Events" team actually do in Claude? The developer fetches that team, called a group in Claude Enterprise (claude.ai), and finds only identifiers.

Those identifiers, in the group's `role_ids` field, point to the custom roles attached to it. The Admin API's custom role endpoints turn each one into a name and permissions:

```
GET /v1/organizations/rbac_groups/{rbac_group_id}
GET /v1/organizations/rbac_roles/{rbac_role_id}
GET /v1/organizations/rbac_roles/{rbac_role_id}/permissions
```

The group call needs the `read:rbac_groups` scope, and the role calls accept `read:members`.

The brand shares a parent organization with sister companies, so some lookups can fail. Groups are shared across the parent, but every organization has a role catalog of its own. A role belonging to another organization under that parent returns 404 for this key, and the code should expect it.